**How to shape a sampling request in an existing MCP server**

These steps are for maintainers of a Model Context Protocol (MCP) server that already uses Sampling, meaning it asks the client for LLM generations with `sampling/createMessage`. The feature is deprecated as of protocol version `2026-07-28`, and new implementations SHOULD NOT adopt it.

1. **Pick the kind of interaction.** Text, audio and image-based interactions can all be requested. Including context from MCP servers in the prompt is optional, and the `includeContext` values that request it, `"thisServer"` and `"allServers"`, are deprecated.

2. **State model preferences if you have any.** The `modelPreferences` object in `params` takes `hints`, an array of objects that each name a model, plus three numeric priorities for cost, intelligence and speed:

   ```json
   {
     "hints": [{ "name": "claude-3-sonnet" }],
     "costPriority": 0.3,
     "intelligencePriority": 0.8,
     "speedPriority": 0.5
   }
   ```

   Control over model selection remains with the client.

3. **Check the client before offering tools.** Look for `sampling.tools` in `_meta.io.modelcontextprotocol/clientCapabilities`. A client MUST declare that capability to receive tool-enabled sampling requests, and a server MUST NOT send one to a client that has not declared it. When the capability is absent, do not send a tool-enabled request.

4. **Define the tools for this request.** When the client does support tool use, list the definitions in the `tools` array. Their scope is this sampling request, and they do not need to match any registered tool, so a tool can be designated just for the LLM's use in this flow.